**Image already uploaded with Claude's Files API. How do I use it in a message?**

Use the `file` source type. In the Claude Messages API, a picture is a content block with `"type": "image"`, and its `source` object tells the API how the picture is supplied. The `file` type is the one that points to an image uploaded through the Files API.

It sits alongside two other source types. With `base64`, the encoded image data goes in the request itself, and with `url`, the request gives the image's web address. Only `file` is tied to a Files API upload, so the order of work is to upload the image first and then reference it from the image block in your `user` message.